Tool runner is the name of the helper in Anthropic's SDK that automates the client tool round trip for the Claude API. Client tools are tools that run in the developer's application, and their round trip consists of a `tool_use` block from Claude, execution of the tool, and a `tool_result` block sent back. With the tool runner, the SDK runs the developer's tools and returns their results to Claude automatically, so the developer doesn't write that exchange by hand.